# Deciding whether to bring claude.ai memory into Claude Desktop on 3P

When you import claude.ai history into Claude Desktop on third-party (3P), memory is optional. In version 20.10192.0 or later, the wizard's **Review** step shows a **Bring Claude’s memory too** checkbox if the export contains memory. These questions settle how to set it.

**Did you make the export yourself?** Select the checkbox only if you did. Claude starts using imported memory immediately in your chats, tasks, and scheduled tasks. The default depends on the path: selected if you signed in to claude.ai, cleared if you chose a file.

**Do you already have memory notes in the app?** They are safe, since the import doesn't replace them.

**Has your administrator turned memory off?** In that case the import brings no memory at all.

**Are you importing a project with a main chat and threads?** Claude Desktop 20.24353.0 or later imports these. The project's memory comes only with the checkbox selected, and notes that can't be matched to one project are left out. Its files and scheduled tasks never come. If the export is from a Team or Enterprise plan, it holds neither that project's memory nor its instructions.

**Might you undo the import?** The **Remove** button under **Import history** in **Settings > Import & export** treats memory in these ways:

| Memory | Result of **Remove** |
|---|---|
| Outside projects | Stays until you delete the notes |
| A project's notes, 20.24353.0 or later | Deleted with the project |
| A project's notes, earlier versions | No longer shown in the app, so delete unwanted notes before removing the import |